**Worked example: a night when one export is missing**

Suppose the Fairview site has scheduled `morning-plant-pulse`, the overnight reporting skill in the Claude for Manufacturing plugin, and one night the maintenance export never lands in the export folder. The skill's instructions to Claude cover each step of that run.

The run goes ahead. It asks no questions, because nobody is there at 4am to answer them. The day record, keyed `<site>_<YYYY-MM-DD>`, is marked `data_complete: false`. The gap is shown at the top of the page and as a gap in the trend, and it is never drawn as a zero.

Next comes the dashboard. Each site has one Operations Command Center dashboard, with a 14 and 30 day trend, which the first run creates and every later run updates. Claude looks first for the stored URL on the `## Dashboards` line of the Open work page, then for the exact title, here "Fairview: Operations Command Center". A new dashboard is created only if neither lookup finds one. The record goes into the dashboard's own `pulse_days` collection, which holds one record per production day. Week-over-week movers are drawn from those stored records and never from a prior page.

Then Claude publishes. If the publish returns a URL in this run, the reply may say "updated". If publishing is not possible, the page is saved to `pulse-output/` and the reply says "the dashboard was not updated." In both cases the reply is a summary of about 150 words that names the page. The full page appears in the reply only if nothing could be written.

If the export arrives later and someone runs the pulse again for that day, no duplicate results. The skill is idempotent, meaning that a re-run overwrites that day's record on the same dashboard.